After capturing the screen for Claude, an application makes three small decisions. The format should be PNG or JPEG, encoded in base64. A large capture may be compressed, which can help performance. Context that is relevant to the image, for example when it was taken or what state the display was in, should travel with it as metadata. This guidance applies to screenshots sent back as results of Claude Platform's computer use tool.